**The Zoom Healthcare API reference in the Zoom plugin**

Anthropic's knowledge-work-plugins repository on GitHub holds a partner-built Claude plugin for planning, building and debugging Zoom integrations. The Zoom plugin's rest-api skill carries a reference file for the Zoom Healthcare API at `skills/rest-api/references/healthcare.md`. The file calls itself the "Authoritative endpoint inventory for Healthcare" and says that it mirrors the official Zoom API Hub OpenAPI document for this product area.

An endpoint inventory is a list of the HTTP methods and paths that an API offers. In this case the list is short. The reference counts 3 endpoint operations, spread over 2 path templates and grouped under 1 tag. A path template is a path that may contain a placeholder in braces, and the two templates here are `/clinical_notes/notes` and `/clinical_notes/notes/{noteId}`. The single tag, which is the label that groups the operations, is `clinicalnotes`.

The file names the document that it mirrors. Its canonical OpenAPI JSON is at https://developers.zoom.us/api-hub/healthcare/methods/endpoints.json, and it gives the base URL of the API as `https://api.zoom.us/v2`. According to the file's notes, the methods and paths in its tables are generated from the official Zoom API Hub `paths` object.

Those notes also set the file's role within the skill. It is meant for endpoint discovery and inventory. The rest-api skill's `examples/` folder serves a different purpose: it shows orchestration patterns, and the reference says that it is not to be used as the canonical source of path names.